`allowManagedModsOnly`, set on Claude Code's `sec-default` plugin, keeps out a person's hooks module and only the module: none of its hooks, tools or commands join. The plugin continues past the user tier (where a person's installed plugins sit) with `provides.modules` emptied, and its other parts load unless the organization's prepended or appended mods refuse or narrow it. The module's top-level code does still run once, inside the closed context where every hooks module is evaluated, with no call on `$` served.